Anthropic's description of its webinar "The State of Cybersecurity: What Frontier AI Changes for Security Leaders" opens with a claim about the threat landscape: "Attackers now use AI to find and exploit software vulnerabilities." Two consequences follow in Anthropic's account. Security teams come under pressure to find and fix those vulnerabilities sooner, and security programs change how they set priorities and how they measure their teams. The session was scheduled for Nov 5, 2026.